Running an agent nightly, weekly or "every Monday at 7" on Claude Managed Agents takes a scheduled deployment. Three fields define it: `expression` holds the cron line, `timezone` holds an IANA zone, and `initial_events` carries the kickoff. Before relying on the cron, the manual `run` endpoint gives an instant test. An agent that runs only on request needs none of this, since creating a plain session and kicking it off is enough. These mappings make up part of Q5, "Cadence", in the interview guide of Anthropic's launch-your-agent skill.